Closing the browser toolset is a step you own, because the tool runner in Anthropic's Python and TypeScript SDKs never does it for you. Connecting the toolset (beta) takes less effort: put the driver instance directly in the `tools` list, written `tools=[browser]` in Python or `tools: [browser]` in TypeScript. A driver is the object that operates the browser. This Python example uses a made-up provider class and an `Anthropic` client named `client`:

```python
with ExampleBrowser() as browser:  # made-up provider class
    runner = client.beta.messages.tool_runner(
        model="claude-opus-5-6",
        max_tokens=1024,
        tools=[browser],
        messages=[{"role": "user", "content": "Read the heading of example.com."}],
    )
    for message in runner:
        print(message)
```